Work that ended while a C# client was disconnected from a Claude Managed Agents session (beta) is not announced again, because a new stream carries only later events. Reading it would leave the loop with no event to exit on. The client has to spot the finished state itself, from the session status and the history. It quits if the session is `terminated`. It also quits if the latest status event is an idle, no `user.message` or `user.define_outcome` follows it, and its stop reason isn't `requires_action`.